A low-cost loop or b-roll clip with no speech calls for Kling 3 Pro under the model roles set by the QuickDesign CLI skill. Editing an image, or building a product composition from multiple references, goes to Nano Banana 2 by default. For a talking avatar, a promo or a UGC-style video, the skill's default choice is Seedance 2.0 R2V, the reference-to-video model. Its image-to-video sibling, Seedance 2.0 I2V, is a niche option that Claude picks only after an explicit request from the user.